**Can I tell Claude in Excel to go open last quarter's deck and update it? And do I have to direct it to each app step by step?**

You don't have to direct each step, but you do have to open the deck yourself. In Microsoft 365 cross-app mode, you describe a task that spans several files or apps and Claude coordinates automatically. It uses the Excel, PowerPoint, Word, and Outlook add-ins to read from and write directly to workbooks, presentations, documents, and email threads while you stay in one place. Claude reaches only what is currently open, and it cannot create, open, close, or switch files directly. Open the deck in PowerPoint with the Claude add-in active and "Let Claude work across files" turned on, then ask.